Botify MCP is a plugin listed in the Claude marketplace on claude.com, where it carries the tagline "AI search visibility, from insight to action". Its job, according to the listing, is to bring a user's GEO and SEO data from Botify into Claude. The listing page offers an "Add to Claude" link and names the tools that come with the plugin.